# Worked example: filling a missing fiat price in TRES Finance

The tres-cost-basis skill, part of the TRES Finance plugin for Claude Code, repairs missing prices with the `bulkFiatEdit` GraphQL mutation. The mutation overrides an asset's fiat unit price across a date range, which suits MISSING_FIAT issues (sub-transactions that have no fiat price) and OTC price corrections.

Suppose a historical price lookup returned $0.085 per token for asset class 4272 at `2020-11-24T09:01:26Z`. An `assetClassId` can be found by first querying `assetClass` by symbol. Claude would prepare this call:

```graphql
mutation BulkFiatEdit(
  $assetClassId: Int!,
  $currency: Currency!,
  $startDate: Date!,
  $endDate: Date!,
  $unitPrice: Float!,
  $updateExistingFiat: Boolean
) {
  bulkFiatEdit(
    assetClassId: $assetClassId,
    currency: $currency,
    startDate: $startDate,
    endDate: $endDate,
    unitPrice: $unitPrice,
    updateExistingFiat: $updateExistingFiat
  ) {
    success
    message
  }
}
```

```json
{
  "assetClassId": 4272,
  "currency": "USD",
  "startDate": "2020-11-24",
  "endDate": "2020-11-24",
  "unitPrice": 0.085,
  "updateExistingFiat": false
}
```

Three choices in those variables follow the skill's instructions and the mutation's default. The `unitPrice` is the looked-up figure. Both dates are the transaction's own day, because the skill tells Claude to keep the range tight so that prices on other transactions aren't overwritten. The optional `updateExistingFiat` flag stays at `false`, its default, which only fills in missing fiat values; `true` would overwrite every fiat value in the range.

Before executing anything, Claude is told to confirm these parameters with the user every time, since one call can write fiat values to many sub-transactions. The response carries two fields, `success` and `message`.